A freelance web developer named Tomás is about to share a Claude Code slash command with people whose machines and habits he will never see. He asks a colleague which design qualities to aim for when he can't watch anyone run it.

His colleague points to the marketplace guidance in the plugin-dev plugin's command-development skill (`marketplace-considerations.md` in anthropics/claude-plugins-official). Its Distribution Design group names five principles for commands distributed through marketplaces: Universal, Self-contained, Graceful, Forgiving and Helpful.

Tomás can turn each into a question. Does the command work across platforms and environments? Are its dependencies minimal and its requirements clear? Does it degrade gracefully when a feature is unavailable? Does it anticipate and handle user mistakes? Does it offer clear errors, good defaults and excellent docs?